Every software change at Ingrid Lindqvist's engineering consultancy passes through one security reviewer, and requests tend to sit in his inbox with no deadline. Ingrid, an admin, has already read what will change when chat and Cowork are combined and has passed it to IT, security and procurement. She does not want the project to stall in that inbox.

Her next step is the second of four stages for moving to unified Claude, which brings chat and Cowork together in one experience. The Claude Academy collection "Move your organization to unified Claude" names this stage "Review security," and it asks for two actions: send the guide to the organization's reviewer, and agree a decision date. For Ingrid, that means sending her reviewer the guide and settling with him on the day he will decide. Stage three, "Set up and pilot," comes afterward.